One role name keeps turning up beside three kinds of activity in a ski resort's AWS records for its Claude-based lift-pass help bot: new files, erased files and short-lived test files. The resort's engineer suspects that a single session can do all of it.

In the Enterprise Frontier Safeguards (EFS) setup for a customer-held Amazon S3 bucket, the role `anthropic-efs-${RoleDigest}-transcripts` is shared, but every S3 statement is conditioned on `aws:SourceIdentity`, the label for a session's job:

| Source identity | S3 actions | Where |
|---|---|---|
| `anthropic-efs-transcripts` | `s3:PutObject` | `transcripts/*` |
| `anthropic-efs-transcripts-removal` | `s3:ListBucketVersions`, `s3:DeleteObjectVersion` | `transcripts/*` |
| `anthropic-efs-transcripts-check` | `s3:PutObject`, `s3:ListBucketVersions`, `s3:DeleteObject`, `s3:DeleteObjectVersion` | `transcripts/test-setup/*` |

So a writing session cannot delete, a removal session cannot write, and the setup check handles only its own probe folder. Grouping the records by source identity separates the three jobs.